The Intuit QuickBooks plugin in Claude can be used by accountants for routine client work, like categorizing transactions and reconciling statements. Intuit Accountant Suite has its own, separate plugin, which is available in beta in the United States. To add that one, search for "Intuit Accountant Suite" in Plugins at claude.ai/plugins.